"Tool reference 'unknown_tool' not found in available tools" is an example of a 400 `invalid_request_error` that the Claude API returns with tool search. It means a `tool_reference` block, which points to a discovered tool by name, names something absent from the request's `tools` array. The remedy is a complete definition in `tools` for every tool that could be discovered:

```json
{
  "name": "my_tool",
  "description": "Full description here",
  "input_schema": {
    "type": "object"
  },
  "defer_loading": true
}
```